**Q: I know Claude Opus 5.6 refuses forced tool calls in normal requests. Surely token counting and batch jobs don't care, though? I'd rather not touch those payloads.**

They do care. On Claude models that reject forced tool use, such as Claude Opus 5.6 and Claude Fable 5.1, a `tool_choice` of `{"type": "any"}` or `{"type": "tool", "name": ...}` produces the same 400 on `count_tokens` and in Batches:

```
tool_choice: type "tool" and "any" are not supported for this model.
```

So the payloads you send for counting tokens and the requests you submit in Batches need the same edit as your regular Claude API calls. Change `tool_choice` to `{"type": "auto"}` and put the instruction to use the tool in the prompt.